**Q: Is Outtake's Recon Agent in use, or still a prototype?**

It was in use as of Anthropic's July 22, 2026 article, which states that the Recon Agent was live and running investigations. The Recon Agent is a long-running autonomous cyber investigator from the AI cybersecurity company Outtake. The team prototyped it in Claude Code and moved to the Claude Agent SDK to take it into production. It investigates the network behind an impersonation such as a cloned login page, maps the connected infrastructure in a graph, and produces a report with the investigation process, a threat actor profile and a reconstructed timeline of what the attacker did.